Who operates the service and which features come with it are the two points Anthropic says separate the options AWS customers have for building on Claude models. One option was announced as generally available on May 11, 2026, and the other continued to be offered alongside it. The newer one is the Claude Platform on AWS, and the one that remains available is Claude on Amazon Bedrock.